**A second pair of eyes on every file**

An engineering manager at a game studio wants one plain rule: nothing merges on GitHub until someone who didn't write it has approved it. So far the team relies on reminders in chat.

Claude Approvals can ask for this. She adds the rule below to a root policy file that she enforces, and the **Claude Approvals** check then requires approval on every path from one person other than the authors:

```yaml
# .claude/approvals.yml
version: 1
rules:
  - purpose: "A change takes one person who isn't an author."
    paths: ["**"]
    nested: inherit
    verdict:
      claude: comments
      seats: [{ count: 1, from: [humans, "!pr/authors"] }]
    advisory: [claude/code_review]
```

For paths that need more people, she copies the rule, narrows `paths`, and raises `count`. The check blocks merges only where GitHub requires it. If there is an organization policy, this rule can replace its rules, even stricter ones, unless they first have `nested: inherit`.